A claim term like "about" or "substantially" raises definiteness risk under *Nautilus, Inc. v. Biosig Instruments, Inc.*, 572 U.S. 898 (2014). A computer-implemented term carries Alice / §101 exposure on the invalidity side. A term shaped by amendments, arguments or disavowals during prosecution brings in *Festo* estoppel and *Phillips v. AWH Corp.*, 415 F.3d 1303 (Fed. Cir. 2005). These pairings of term type and authority come from the claim construction check in the patent workflow of `/claim-chart`, a skill in Anthropic's litigation-legal plugin.